**Review comments on a Security posture integration**

The change under review adds a tool that reads Security posture data through the Compliance API for a Claude Enterprise organization. Security posture rates Claude settings against Anthropic's recommended controls, and an attestation is a person's recorded statement about one control. The author listed four assumptions in the description.

*"An attestation holds until a person clears it."* Clearing or changing is one of three endings. The attestation also ends when `review_date`, its end date, arrives. On automatic and information-only controls it ends when the current value changes, and an accepted risk on some automatic controls ends when the check passes. Please handle all three.

*"`rating` is pass or fail."* The results endpoint returns `id`, `display_name`, and `rating` for each control it lists, and `rating` has four possible values: `passed`, `failed`, `not_attested`, and `descriptive`. The parser needs a branch for each.

*"`read:compliance_org_data` is enough to show who attested."* That scope allows the call. Reading the attester's user ID in `attested_by` takes `read:compliance_user_data` as well, or else `read:org_audit`. The endpoint does not always return the field, so allow for its absence. With the right scopes, the key can read it for attestations that predate our access.

*"Nothing is stored because we use customer-managed encryption keys."* Anthropic stores each control's most recent attestation and its comment, if one was saved. Customer-managed encryption keys, zero data retention for Claude Code, and a HIPAA-ready Enterprise plan do not prevent attestations from being stored. The same goes for the note about deletion: deleting the organization disables its own keys, while its activities remain in the Activity Feed, which retains activities for 6 years.